**Q: So a user went through Sign in with Claude a second time and approved offline access again, and we kept the refresh token from the first time. It's the same user, so the old token is still fine, right?**

No. The later sign-in with offline access ended the earlier tokens, and refreshing with a replaced refresh token returns `invalid_grant`. Store only the user's newest refresh token. When the error does arrive, treat the user as signed out and send them to sign in again with offline access. Apps that keep tokens on each device should let the user start that sign-in, because it ends the tokens on their other devices. This is beta behavior of Sign in with Claude and can change.